Environment and Container in Claude Managed Agents relate as template and instance. The Environment is managed at `/v1/environments` and defines the configuration for container provisioning. The Container is what results: an isolated compute instance that acts as the workspace where the agent's tools (bash, file operations, code) execute. Only the template has an API endpoint; the Container has none.